"What do I actually do first?" asks the head of a university research software group, who has approval to give her six programmers Claude Code under one organizational plan.

With Claude for Teams or Claude for Enterprise, setup takes three steps:

1. **Subscribe.** The organization subscribes to Claude for Teams, or contacts sales for Claude for Enterprise. Teams is self-service and best for smaller teams, so it suits a group of six.
2. **Invite team members.** She sends the invitations from the admin dashboard.
3. **Install and log in.** Each programmer installs Claude Code and logs in with a claude.ai account.

For the last step, a programmer runs `claude` in the terminal, which normally opens a browser window for login on first launch, and uses the claude.ai account that the team admin invited. The terminal shows `Login successful` when login completes.